**`seed_read_state` control subtype**

`seed_read_state` is a control subtype added in version 0.2.83 of the Claude Agent SDK for TypeScript. It seeds `readFileState` with an entry holding a file's path and modification time:

```ts
{path, mtime}
```

The purpose is to let the `Edit` tool work after the `Read` call that originally loaded the file has been removed from context.